"Skipped" is the single word that a climbing gym's automation sends back for steps it abandons. Claude Opus 5.5 renews memberships in a desktop front-desk program, and when one action in a turn breaks, the developer's code labels the later ones that way and marks them as successes.

The computer use toolset (`computer_toolset_20260801`) on the Claude API has specific halt text for this case, meaning the message for actions left unrun after a failure in the same turn. It goes in `content`, and `is_error` is true:

```json
{
  "type": "tool_result",
  "tool_use_id": "<id>",
  "toolset_name": "computer",
  "content": "Not executed: an earlier computer action in this turn failed.",
  "is_error": true
}
```

Each skipped `tool_use` block gets its own copy, with that block's ID replacing `<id>`. The action that actually broke gets a short description of its own problem rather than this sentence.